"What would you do with it first?" is the question that narrows a vague request like "connect my ERP" into something finishable, such as seeing open work orders in a morning brief. Without it there is no definition of done: the work grows into a project, it stalls, and the owner decides the capability as a whole doesn't work. "Start with one endpoint that unblocks one thing" is the guidance Claude receives from the build-connector skill in Anthropic's Small Business plugin.